**Q: `max_items = 0` on `anthropic_beta_skills` gives me an empty list, yes?**

It does the opposite. In the Anthropic Terraform provider, the `anthropic_beta_skills` data source lists skills, and its optional `max_items` argument is the maximum number of items to fetch. A value of 0 is treated the same as leaving the argument unset: all items are fetched. To limit the result, give it a positive number.

```hcl
# Fetches every skill
data "anthropic_beta_skills" "everything" {
  max_items = 0
}

# Fetches at most 5 skills
data "anthropic_beta_skills" "few" {
  max_items = 5
}
```

The first block behaves like one that has no `max_items` line at all.